**I want a mock for unit tests before our key arrives. What JSON should a fake of the Compliance API's remote session messages call return?**

Give it three top-level keys. `session` is an envelope of metadata about the cloud session (its `id`, `status`, `product_surface` and so on), `data` is the array of messages, and `next_page` is `null` on the final page. Each item in `data` has this shape:

```json
{
  "id": "csev_01HjKmNpQrStUvWxYzAbCdE2",
  "role": "user",
  "created_at": "2026-07-01T17:04:05Z",
  "content": [{"type": "text", "text": "...", "truncated": false}],
  "sent_by_user_id": null,
  "content_unavailable": false
}
```

The real call is `GET /v1/compliance/apps/sessions/remote/{session_id}/messages`, available to Claude Enterprise organizations. For a realistic mock, add an `assistant` message too, since `role` is either `user` or `assistant`.